A continue request is how every turn after the first is sent on a message thread, the short-lived server-side conversation in the Claude Messages API (beta). It contains only messages added since the previous response and names that response in `previous_message_id`. Omit `system` and `tools`, because the thread retains what the create request supplied. The `id` of each new response is used on the following turn. In this Python example, `first` is the response that created the thread:

```python
second = client.beta.messages.create(
    model="claude-opus-5-6",
    max_tokens=1024,
    messages=[{"role": "user", "content": "Does a return need the original box?"}],
    thread={"type": "continue", "previous_message_id": first.id},
    betas=["message-threads-2026-08-12"],
)
```